# How to Set Up a Server and One Tool with v1 of the MCP TypeScript SDK

These steps follow the quick reference in the Node/TypeScript guide of Anthropic's mcp-builder skill. They apply to projects already on v1 of `@modelcontextprotocol/sdk`; a new MCP (Model Context Protocol) server should follow the v2 guide instead.

**Step 1: import the pieces.** Three imports come from the SDK: the server class and two transport classes, one for streamable HTTP and one for stdio. The other two are `express` and Zod's `z`, which builds validation schemas.

```typescript
import { McpServer } from "@modelcontextprotocol/sdk/server/mcp.js";
import { StreamableHTTPServerTransport } from "@modelcontextprotocol/sdk/server/streamableHttp.js";
import { StdioServerTransport } from "@modelcontextprotocol/sdk/server/stdio.js";
import express from "express";
import { z } from "zod";
```

**Step 2: create the server.** `McpServer` takes an object with a name and a version.

```typescript
const server = new McpServer({
  name: "service-mcp-server",
  version: "1.0.0"
});
```

**Step 3: register a tool.** Pass `registerTool` three arguments: the tool's name, a configuration object, and an async handler that receives the input parameters.

```typescript
server.registerTool(
  "tool_name",
  {
    title: "Tool Display Name",
    description: "What the tool does",
    inputSchema: { param: z.string() },
    outputSchema: { result: z.string() }
  },
  async ({ param }) => {
    const output = { result: `Processed: ${param}` };
    return {
      content: [{ type: "text", text: JSON.stringify(output) }],
      structuredContent: output // Modern pattern for structured data
    };
  }
);
```

**Step 4: return the result in two forms.** The handler above sends the same data twice. Under `content` it appears as a text item holding the JSON string of `output`. Under `structuredContent` it appears as the object itself, which the guide labels the modern pattern for structured data.